The operations director of a regional physiotherapy group wants staff and in-house developers to work with patient information in Claude. Her lawyer asks whether Anthropic will sign a contract for that kind of work, and for which products.

Anthropic provides a Business Associate Agreement (BAA) that covers its HIPAA-ready commercial services. Examples are the first-party API, Claude in Microsoft Foundry, and Enterprise plans. The group's developers could therefore look at the first-party API or Claude in Microsoft Foundry, while the clinic staff would use a Claude Enterprise plan.

The agreement comes with conditions. Customers of the HIPAA-ready services are subject to certain configuration requirements, and there are limits on which features and integrations are available. The director should check each feature her teams plan to use against the BAA coverage before any patient information goes in.